**Filling in a feature matrix. For thinking combined with tool use, what do I put under platforms, status, and ZDR?**

Enter stable for the status. Claude's thinking with tool use is stable on each of these platforms:

- Claude API
- Amazon Bedrock
- Amazon Bedrock (bedrock-runtime)
- Claude Platform on AWS
- Claude Models on Google Cloud (Anthropic managed)
- Claude Models on Google Cloud (Google managed)
- Microsoft Foundry

Under zero data retention (ZDR), enter eligible, along with the caveat that restrictions apply to Covered Models. One footnote is worth adding to the status cell: extended thinking is deprecated, and it appears after a tool result only with a beta, whereas adaptive thinking can appear there on every model that has it.